**The two print calls in the event loop**

The event loop of the Python async tools tutorial program for Claude Managed Agents (beta) prints in two places:

```python
case "agent.message":
    for block in event.content:
        if block.type == "text":
            print(block.text)
case "session.status_idle":
    if event.stop_reason.type != "requires_action":
        print(f"Session idle: {event.stop_reason.type}")
        break
```

The first shows the agent's messages, which usually include the release note draft along with the deploy's outcome. The second writes one `Session idle:` line after them and exits the loop, so it comes last.